**Did TAMKO end up wiring Claude into each plant separately?**

Only at first. TAMKO Building Products began by building Claude's data connections one plant at a time. CEO David Humphreys said it became clear that this approach would take too long, because the roofing manufacturer's plants have so much in common. TAMKO switched to six shared connections that serve the whole company. Humphreys described the result of giving AI that view of the plants: "When AI knows your plants, you stop telling it what to do. It starts telling you."